`basic` is the Claude Tag Bundle credential type whose `auth` object holds a `username` and a `password`. In the Claude Tag API, a beta available to Claude Enterprise organizations only, `username` must be 1–512 bytes, so it can't be empty. The `password` can be as large as 8,192 bytes. Both limits are counted in bytes, not characters. A request that goes outside either one returns `400` with no error code.